**Q: First week using Anthropic's Rust SDK here. How do I put someone into a workspace, and how do I check who's already in it?**

Both jobs belong to `client.organization().workspaces().members()`, where each member of a workspace is a `WorkspaceMember`.

To put someone in, call `add(MemberAddParams)`. It sends `POST /v1/organizations/workspaces/{workspace_id}/members`, and awaiting it returns a `WorkspaceMember`. To check who is there, call `list(MemberListParams)`. It sends `GET /v1/organizations/workspaces/{workspace_id}/members`, and awaiting it returns `Page<WorkspaceMember>`.

The two methods share one path and differ in the HTTP verb. The method for putting someone in is named `add`, and the members resource has no `create`.